A research notebook product ran the `ls *.py` command that Claude asked for, and now its developer has a file list but no answer for the user.

With the bash tool, the output returns to Claude in a second request that continues the conversation. That request declares the tool again and includes three messages: the original question, the assistant's `tool_use` block and a `tool_result` with the same ID. In the Python SDK:

```python
client = anthropic.Anthropic()

response = client.messages.create(
    model="claude-opus-5-6",
    max_tokens=1024,
    tools=[{"type": "bash_20250124", "name": "bash"}],
    messages=[
        {"role": "user", "content": "List all Python files in the current directory."},
        {"role": "assistant", "content": [{
            "type": "tool_use",
            "id": "toolu_01A09q90qw90lq917835lq9",
            "name": "bash",
            "input": {"command": "ls *.py"},
        }]},
        {"role": "user", "content": [{
            "type": "tool_result",
            "tool_use_id": "toolu_01A09q90qw90lq917835lq9",
            "content": "analysis.py\nprocess_data.py\n",
        }]},
    ],
)
```

The response holds either a further command for the same session or the finished answer. Keep running commands and returning results for as long as `stop_reason` equals `tool_use`.